**I'm sizing a load test and looked under Usage in the Console for my Claude API limits. Wrong place?**

Yes, limits were given their own tab. On June 27, 2024, the Developer Console added a Rate Limits tab for viewing your current API rate limits, linked in that release at `console.anthropic.com/settings/limits`. The Usage and Cost tabs, added the same day, answered a different question: they showed API usage and billing broken down by dollar amount, token count, and API keys. For a load test, Rate Limits is the tab that was built to show the current limits, while Usage reports what you have consumed.